**What is `requires_action` asking me to do?**

*My Claude Managed Agents session went idle and the event's stop reason says `requires_action`. Will it sort itself out?*

That value of `stop_reason.type`, on a `session.status_idle` event, tells you the session has paused for a tool call. Whether waiting helps depends on which kind of call it is.

If the agent called a custom tool, or the session is asking for confirmation of a tool call, nothing but your code can answer. An application whose agent uses either needs logic to respond to those calls.

On a self-hosted server there is another case: a worker-run tool such as `bash` that no worker has taken for about 3 minutes. That pause ends when a worker returns the result.